Every night, a hotel-concierge chatbot written with the Python SDK replays a set of sample guest requests. Its maintainer wants the job to print how many tools Claude asks for at a time, without crashing on a run where no tool is requested.

The Message objects returned by `client.messages.create` contain what is needed. Each tool request is a content block whose `type` is `"tool_use"`, and parallel tool use places several in one message:

```python
messages = []  # Message objects returned by client.messages.create across your run

tool_call_messages = [
    msg for msg in messages if any(block.type == "tool_use" for block in msg.content)
]
total_tool_calls = sum(
    len([block for block in msg.content if block.type == "tool_use"])
    for msg in tool_call_messages
)
avg_tools_per_message = (
    total_tool_calls / len(tool_call_messages) if tool_call_messages else 0.0
)
print(f"Average tools per message: {avg_tools_per_message}")
```

The filter keeps only messages with a tool request, the sum counts those requests, and 0.0 covers an empty list. A value above 1.0 shows that parallel calls are working.